The old credential goes away last. That ordering governs the move from a legacy workspace key to a personal or service account key for the Claude API. You begin by settling which of the two key types fits, then create that key, and next put it in place of the old one in `ANTHROPIC_API_KEY` or a secrets manager. Retirement of the workspace key comes only after those three steps. Decide, create, deploy, retire: these four steps make up workspace key replacement on Claude Platform.